# Troubleshooting Claude Code deep links: missing links, `cmd.exe` quoting and terminal choice

These entries concern `claude-cli://` URLs, the deep links that launch Claude Code in a new terminal window with a pre-filled prompt.

**Symptom: a link on GitHub shows its label, and nothing is clickable.**
GitHub's Markdown rendering does not allow the `claude-cli://` scheme. A deep link written into a README, issue or wiki there is reduced to its label text. Wrap the URL in a code block so that readers can copy it into the browser's address bar.

**Symptom: `start` in Windows `cmd.exe` does not treat the quoted link as a URL.**
The `start` command takes the first quoted argument it sees as a window title. Supply an empty title, then the link:

```cmd
start "" "claude-cli://open?repo=acme/payments&q=review%20open%20PRs"
```

From PowerShell, the equivalent is `Start-Process` with the URL alone:

```powershell
Start-Process "claude-cli://open?repo=acme/payments&q=review%20open%20PRs"
```

**Symptom: the session appears in an unexpected terminal.**
The handler that receives the link detects a terminal emulator, and the rule differs by operating system.

- On macOS, Claude Code remembers which terminal hosted your most recent interactive session and uses it again. The supported terminals are iTerm2, Ghostty, kitty, Alacritty, WezTerm and Terminal.app. Start `claude` once in the one you prefer.
- On Linux, the `$TERMINAL` environment variable is honored first. After it comes `x-terminal-emulator`, and after that a list of common emulators.
- On Windows, the order of preference is Windows Terminal, PowerShell, then `cmd.exe`.